An operations lead named Dele leaves an agent working on inventory reports in a terminal that nobody watches. He wants the agent's notices copied to the team's status screen, each with a heading.

With the Python Agent SDK (`claude-agent-sdk`), he registers a hook, an async callback, for the `Notification` event. The callback receives a `NotificationHookInput`. Two string fields are required: `message`, the notification content, and `notification_type`, the type of notification. A third string, `title`, is optional, so indexing `input_data["title"]` would fail whenever it is missing. Dele falls back to the type for his heading.

```python
from typing import Any
from claude_agent_sdk import ClaudeAgentOptions, HookMatcher, HookContext


async def forward_notice(
    input_data: dict[str, Any], tool_use_id: str | None, context: HookContext
) -> dict[str, Any]:
    heading = input_data.get("title", input_data["notification_type"])
    print(f"{heading}: {input_data['message']}")
    return {}


options = ClaudeAgentOptions(
    hooks={"Notification": [HookMatcher(hooks=[forward_notice])]}
)
```